**Route name and internal URL rules (MCP tunnels, Claude Enterprise)**

The name and the internal URL are the two halves of a tunnel route, and a Claude Enterprise tunnel stack must have at least one route. Names are built from lowercase letters, digits, and hyphens. Internal URLs follow `scheme://host:port` and carry no path:

```yaml
docs: http://docs-mcp.example.corp:8080
```

When the scheme is `https://`, the proxy settings must also supply either `include_system_cas` or a mounted `ca_file`.